Storing only `YOUR_TOKEN` is not enough when a service expects the header `Authorization: Bearer YOUR_TOKEN`. A Claude Tag Bundle credential takes the complete header value, so the scheme word `Bearer` has to be part of it, with no space at the start or end. That secret string goes in `value`, paired with the header's `name`, and both are required. A header of the same name in Claude's request gets replaced. The pairs form the `headers` list of the `bearer` credential type in the Claude Tag API (beta, open only to Claude Enterprise organizations).